Hookify rule files, the `.claude/hookify.*.local.md` files used by the hookify plugin in Anthropic's claude-plugins-official repository, apply as soon as they are changed. Editing, enabling or disabling a rule does not call for a restart. The `/hookify:list` command ends its output with a footer that reminds users of this:

```
**Remember**: Changes take effect immediately - no restart needed
```